**Web tools and writing MCP tools beside untrusted input**

`web_fetch` and `web_search` should be turned off, or limited to sites you operate or trust, on a Claude Managed Agents (beta) agent that can write files or change records. MCP tools that write get their own rule when the agent reads MCP results or repository files: enable only the tools the agent needs, and apply `always_ask` in two cases. One is a tool whose changes you cannot undo. The other is a tool that text in a tool result should not be enough to set off.